An energy utility runs a signing service that issues assertions for its maintenance-scheduling agents, and the service accepts only callers that present a client certificate. The engineer needs the agents' server to present one.

On a self-hosted Claude Managed Agents server with `inference.provider: gateway` and `inference.credentials.supplier: oauth_exchange`, that service is the assertion callback, the HTTP endpoint that returns a signed assertion. The required `inference.credentials.assertion.auth.type` chooses how the server authenticates to it. With `mtls`, give two paths: `cert_file` for the client certificate and `key_file` for its private key.

```yaml
inference:
  credentials:
    assertion:
      auth:
        type: mtls
        cert_file: /etc/cma/client.crt
        key_file: /etc/cma/client.key
```

The other type is `bearer_file`, for a callback that checks a bearer token. It requires `inference.credentials.assertion.auth.token_file`, the path of a file that holds the token.